**Letting developers sign in to the gateway through your IdP**

To give a set of developers access to a Claude apps gateway from Claude Code, the work starts in the identity provider (IdP). Create a web application registration there of the confidential OAuth/OpenID Connect (OIDC) kind, and assign to it the people or groups who are meant to use the gateway. The registration takes exactly one redirect URI, built from the gateway's host and a fixed path: `https://<gateway>/oauth/callback`.